`/claude-api cost-optimize` is a Claude API skill that profiles where an app's calls go and then proposes savings, one change at a time. The options it draws on include prompt caching, trimming unneeded input and output tokens, effort, and model choice. Anthropic's October 22, 2026 article on folding subagents says the skill can help bring cost and latency down on a given agent design.